Member methods of a `BetaAbstractBrowserToolset20260801` subclass, the actions of a custom driver for Claude's browser use tool, share one signature pattern: a `BetaToolsetCallContext`, then an input object typed for that action. The toolset class is in beta in the Python and TypeScript SDKs. TypeScript declares members `protected override async` and leaves names such as `left_click` in snake case. A Python example:

```python
def navigate(
    self, context: BetaToolsetCallContext, input: BetaBrowserNavigateInput
) -> BetaBrowserNavigateResult:
    ...
```